`skillScanningEnabled` is the configuration key that turns on skill scanning, the check for malicious user-added skills and plugins, in Claude Desktop on third-party (3P). An administrator sets it to `true` in the MDM profile or in the bootstrap response from a bootstrap server. The new value takes effect at the app's next configuration check and needs no relaunch. One exception applies: on a device that the Enterprise Admin Console or a bootstrap server manages, the app ignores the value that the MDM profile gives for this key.